Amazon Bedrock stands apart as the only platform where the latest Claude models do not use their Claude API IDs. Its IDs are:

- `global.anthropic.claude-fable-5-2`
- `global.anthropic.claude-opus-5-6`
- `global.anthropic.claude-sonnet-5-6`
- `anthropic.claude-haiku-5-5`, which has no `global.` prefix

A listed Bedrock ID is the one for the bedrock-mantle endpoint. The exception is a model that Bedrock serves only on bedrock-runtime, which is listed by its inference profile ID.